A chess coaching site already caps Claude Opus 4.5's reasoning with `budget_tokens`, the thinking token budget used in extended thinking. Now the maintainer wants to control how much work goes into the full reply, and asks whether the cap has to go. It can stay. Claude Opus 4.5 (`claude-opus-4-5-20251101`) is the only extended-thinking-only model that supports the effort parameter, and on this model the two settings work side by side. The order is effort first: choose an `output_config.effort` level in the Messages API request that suits the task. After that, size `budget_tokens` to the reasoning depth required, which would be larger for an endgame analysis than for explaining how a knight moves. The maintainer should also plan ahead, because Claude Opus 4.5 is deprecated on Anthropic-operated platforms, while partner-operated platforms set their own retirement schedules.